The founder of a two-person recipe app is about to submit an MCP connector to the Claude directory. She pictures a staff member reading each entry by hand and switching it on, and she wonders whether that is how it works.

The usual path is different. Anthropic scans each MCP connector submission automatically and, by default, approves it as a Community connector. Approval doesn't put it in the directory: the developer then publishes it, so that step is hers.

Some submissions also get a review from a person. Approval isn't guaranteed on either route, since the scan or a person can ask for changes or decline the listing. She can follow the outcome on the connector's status card in the developer portal at claude.ai/directory/manage.